# One item or a whole list? Argument shapes of the client-side MCP helpers

Anthropic's SDKs include client-side MCP helpers: functions that turn Model Context Protocol (MCP) types into Claude API types for applications that run their own MCP client connection. They spare you manual conversion code, and they need two installs: the Anthropic SDK and an MCP SDK for your language. The helpers do the same jobs in each language, but their arguments differ.

**Tools.** Python's `async_mcp_tool(tool, mcp_client)` handles a single tool, so you call it once for each tool. C# goes the other way: `BetaMcp.ListToolsAsync(mcpClient)` receives only the client. The other five take the tools together with a client or session. The converted tools are meant for the SDK's tool runner, which handles tool execution automatically.

| Language | Tool helper | Tool runner |
| --- | --- | --- |
| Python | `async_mcp_tool(tool, mcp_client)` | `client.beta.messages.tool_runner()` |
| C# | `BetaMcp.ListToolsAsync(mcpClient)` | `client.Beta.Messages.ToolRunner()` |
| TypeScript | `mcpTools(tools, mcpClient)` | `client.beta.messages.toolRunner()` |
| Go | `mcp.NewBetaTools(tools, session)` | `client.Beta.Messages.NewToolRunner()` |
| Java | `BetaMcp.mcpTools(tools, mcpClient)` | `client.beta().messages().toolRunner()` |
| PHP | `BetaMcp::tools($tools, $mcp)` | `$client->beta->messages->toolRunner()` |

Ruby's tool helper belongs to the same group of five: `Anthropic::Mcp.tools(tools, mcp_client)`.

**Prompt messages.** The split falls differently here. Three helpers are plural and take `messages`: `mcpMessages(messages)` in TypeScript, `BetaMcp.Messages(messages)` in C#, and `BetaMcp.mcpMessages(messages)` in Java. Four are singular and take one `message`: `mcp_message(message)` in Python, `mcp.ToMessage(message)` in Go, `BetaMcp::message($message)` in PHP, and `Anthropic::Mcp.message(message)` in Ruby. All seven produce Claude API message format.

Knowing a language's tool helper doesn't tell you the shape of its message helper. Go, PHP and Ruby accept many tools in one call but a single message. Python is singular for both jobs, while TypeScript and Java are plural for both.